Tomás teaches chemistry and keeps combining worksheets into packets, then pulling single sheets back out. Which tool should he reach for? The quick reference table of the `pdf` skill in the research-agent demo (anthropics/claude-agent-sdk-demos) names pypdf, a Python library, as the best tool both for merging and for splitting. Merging relies on `writer.add_page(page)`:

```python
from pypdf import PdfWriter, PdfReader

writer = PdfWriter()
for pdf_file in ["doc1.pdf", "doc2.pdf", "doc3.pdf"]:
    reader = PdfReader(pdf_file)
    for page in reader.pages:
        writer.add_page(page)

with open("merged.pdf", "wb") as output:
    writer.write(output)
```

Splitting with pypdf is listed as one page per file. When Tomás would prefer to stay in the terminal, the table names qpdf as the best tool for a command-line merge, written `qpdf --empty --pages ...`. A full form is `qpdf --empty --pages file1.pdf file2.pdf -- merged.pdf`.